**What zoom-docs.md is for**

`zoom-docs.md`, the Zoom Docs reference in the rest-api skill of the Zoom plugin (Anthropic's knowledge-work-plugins repository), is intended for endpoint discovery and inventory. Its HTTP methods and paths are generated from the `paths` object of the official Zoom API Hub OpenAPI document. The file draws a line between itself and the skill's examples directory, saying: "Use `../examples/` for orchestration patterns, not as the canonical source of path names."